While trying a proposed change that reshapes an attribute, a tester finds that a command for inspecting recorded values fails right after the upgrade. He asks whether that should block the pull request.

The Anthropic Terraform provider's REVIEW.md expects this. It says every schema `Version` bump has two side effects. The first is that `terraform state show` fails until the first apply. The second is that an older provider cannot read state, Terraform's stored record of resource values, that the new provider has written.

Both effects are allowed as part of a break that comes with a state migration, one of the two cases that REVIEW.md does not block when its conditions are shown to hold. Users having to edit their configuration is allowed as well. The instruction to reviewers is to review the migration rather than block the change.